Enterprise Frontier Safeguards (EFS) is described by Anthropic as a combination of two things: the privacy of zero data retention and safeguards for detecting misuse. Anthropic gave this description on September 1, 2026, when EFS was not yet ready, so the pairing was stated as what EFS will provide once it is ready, with the rollout starting later that fall.